The baseline and the first-break turn are the two summary numbers of a preserved-thinking measurement on the Claude API. On models with preserved thinking, such as Claude Fable 5.2, a replayed `thinking` block stays valid only if the system prompt, tools and earlier messages are unchanged. After a test slice of captured conversations is replayed, the baseline is the share of those conversations that have a first break. The first-break turn is recorded for each conversation separately, and it gets compared against the code of the harness, the application that builds the requests, to find the edit.